**Fetching a session thread on Claude Platform on AWS**

*My curl call for a Managed Agents thread uses a bearer API key. We're moving to Claude Platform on AWS. Can I keep it and only swap the host?*

The documented AWS call changes authentication too. It signs the beta Get Session Thread request with AWS credentials:

```bash
curl https://aws-external-anthropic.$AWS_REGION.api.aws/v1/sessions/$SESSION_ID/threads/$THREAD_ID \
    -H 'anthropic-version: 2026-10-21' \
    -H 'anthropic-beta: managed-agents-2026-04-01' \
    --aws-sigv4 "aws:amz:$AWS_REGION:aws-external-anthropic" \
    --user "$AWS_ACCESS_KEY_ID:$AWS_SECRET_ACCESS_KEY" \
    -H "x-amz-security-token: $AWS_SESSION_TOKEN" \
    -H "anthropic-workspace-id: $ANTHROPIC_AWS_WORKSPACE_ID"
```

The region appears twice, in the hostname and in the `--aws-sigv4` value. Your access key ID and secret go in `--user`, the session token goes in `x-amz-security-token`, and the workspace ID goes in `anthropic-workspace-id`. The version and beta headers match those of the direct Claude API example.